If a request contains just one new user message, does the model lose sight of earlier turns? Not when the Claude Messages API is holding the conversation. The API reassembles the entire history on its side and only then invokes the model, so the model gets the whole exchange. Your code receives an ordinary message object in return, the same kind any Messages API call produces. This server-side rebuilding is how message threads, a beta feature set through the `thread` parameter, work.